Can one busy Claude workspace be given more output tokens per minute than its organization has? It can't. If the organization's value is 800,000 and you set the workspace's `output_tokens_per_minute` to 1,000,000 through the Rate Limits API, the larger figure is stored while 800,000 is enforced, since the lower of the two always wins. Allow about an hour for any such change to apply. The response field that reveals the organization's ceiling is `org_limit`. Workspace limits can't be set this way on Claude Platform on AWS.